**Q: SQLite, Python. How do I pull the tables and columns automatically so I can feed them to Claude?**

Query `sqlite_master` for the table names, then run `PRAGMA table_info` on each table. The Claude Cookbook guide "Text to SQL with Claude" (September 23, 2024) does this in its `get_schema_info(db_path)` helper. In each row that the pragma returns, `col[1]` is the column name and `col[2]` is its type.

```python
import sqlite3

def get_schema_info(db_path):
    conn = sqlite3.connect(db_path)
    cursor = conn.cursor()
    schema_info = []
    cursor.execute("SELECT name FROM sqlite_master WHERE type='table';")
    tables = cursor.fetchall()
    for (table_name,) in tables:
        cursor.execute(f"PRAGMA table_info({table_name})")
        columns = cursor.fetchall()
        table_info = f"Table: {table_name}\n"
        table_info += "\n".join(f" - {col[1]} ({col[2]})" for col in columns)
        schema_info.append(table_info)
    conn.close()
    return "\n\n".join(schema_info)
```

The returned string goes into the Claude prompt as the database schema.